No Anthropic SDK is installed in a ferry-timetable voice assistant; its TypeScript backend posts to the Claude API over raw HTTP. The team wants those requests tied to the traces it already records with OpenTelemetry. Code that uses raw HTTP or another client has to place the active span's trace context, the information identifying the current trace, into the request headers itself. A `W3CTraceContextPropagator` does the writing:

```typescript
import { context, defaultTextMapSetter } from "@opentelemetry/api";
import { W3CTraceContextPropagator } from "@opentelemetry/core";

new W3CTraceContextPropagator().inject(context.active(), headers, defaultTextMapSetter);
```

The `inject` method takes three arguments in order: the active context from `context.active()`, the `headers` object for the outgoing request, and `defaultTextMapSetter`. The backend runs this line while its own span is active and then sends the request with those headers. The two packages involved are `@opentelemetry/core` and `@opentelemetry/api`.